Calling `client.beta.messages.create` twice is the Python SDK pattern for pausing and resuming threshold compaction, the beta automatic summarization feature of the Claude Messages API. The first call sets `pause_after_compaction`, the response is appended, and the second call omits the option.

```python
client = anthropic.Anthropic()
messages = [{"role": "user", "content": "Help me build a website"}]
response = client.beta.messages.create(
    betas=["compact-2026-01-12"],
    model="claude-opus-5-6",
    max_tokens=16000,
    messages=messages,
    context_management={
        "edits": [{"type": "compact_20260112", "pause_after_compaction": True}]
    },
)

if response.stop_reason == "compaction":
    messages.append({"role": "assistant", "content": response.content})
    response = client.beta.messages.create(
        betas=["compact-2026-01-12"],
        model="claude-opus-5-6",
        max_tokens=16000,
        messages=messages,
        context_management={"edits": [{"type": "compact_20260112"}]},
    )
```

This `if` overlooks pauses with the `refusal` stop reason, which occur when safeguards block the summary. Keep the original messages whenever the `compaction` block's content is `None`.